Amazon Bedrock reports a structured-output schema enforcement failure on Claude Opus 5.6 and Claude Sonnet 5.6 as a 400, or as an `error` event on a stream. This replaces the 200 with `stop_reason: "schema_enforcement_failed"` that otherwise signals output that never matched its JSON schema. The `error` event also ends a stream on a message thread when part of the tool call has already been sent. In these cases the request itself is valid, so discard the output and handle it the same way as the stop reason.